Marcus is writing a cleanup script that removes an unused trace feed from his company's Claude organization. His notes hold several identifiers and a nickname for the monitoring tool, and he isn't sure which value tells the API what to remove.

The Claude API's Delete a Telemetry Destination endpoint takes one path parameter, `destination_id`. It is a string holding the ID of the telemetry destination, the place the API sends spans to, and it has the form `tdst_...`. Marcus picks the identifier with that prefix and places it at the end of the path:

```bash
curl https://api.anthropic.com/v1/organizations/telemetry_destinations/$DESTINATION_ID \
    -X DELETE \
    -H 'anthropic-version: 2026-10-21' \
    -H "Authorization: Bearer $ANTHROPIC_API_KEY"
```

Here `$DESTINATION_ID` holds the `tdst_...` value. A mistyped ID that matches another destination matters, since a deleted destination can't be restored.